A real estate agent filmed a market update in her cluttered home office, reading from notes taped below the lens. The video needs her name on screen, a tidier backdrop, and some supporting footage, and her gaze is visibly off. The Descript plugin for Claude groups these fixes under polishing the cut. It can add titles, lower thirds (text placed low in the frame), animated text, and b-roll (supplementary footage). It can blur or replace the background, which deals with the clutter. It can also fix eye contact so the speaker looks directly into the camera. She describes the changes to Claude, and Underlord, Descript's AI editor, makes them in a Descript project that she can finish by hand.